**Mapping code execution failures to log messages**

A developer writing log messages for the Claude API code execution tool can cover four failures once, since they apply to the Bash sub-tool and the text editor sub-tool alike. Hitting the rate limit on tool usage shows up as `too_many_requests`. Bad parameters in the tool call show up as `invalid_tool_input`. A call that runs longer than the maximum allowed is reported as `execution_time_exceeded`, and a temporary outage of the tool is reported as `unavailable`. Each value arrives in the `error_code` field of the error content.